# Reading which Claude Tag Bundle Target was removed

To learn which Bundle Target a Claude Tag detach removed, code reads the string in the response that gives the identifier the Bundle Target had; that field is `bundle_target_id`. To recognize the kind of response, it checks for the value `"bundle_target_deleted"`, found in `type`. Both fields sit in the `BetaClaudeTagDeletedBundleTarget` object, which comes back from the beta Detach Bundle endpoint of the Claude API.